**Q: Claude Code prompts me before read-only git commands in a second repo next to my project. I listed it in `additionalDirectories`. Why is it still asking?**

The `additionalDirectories` setting is the wrong tool here. Claude Code 2.1.325, released November 13, 2026, changed read-only git commands so that they ask first when the repository is neither the project's own nor one you have trusted. The way to run them without prompts is to name that repository with the `--add-dir` flag. The release note ruled out the `additionalDirectories` setting for this purpose, so a repository listed only there still gets the prompt. The change was aimed at repositories outside your project that you haven't trusted, which is the situation your neighboring repo is in.